Pinning the set of tools fetched from an MCP server is done by returning a block from an earlier Claude API response. This came with a beta change on September 22, 2026: when a request sent both `mcp-client-2026-09-15` (the MCP connector's header) and `inline-tools-2026-09-15`, the definition in a mid-conversation system message's `tool_addition` block could be an MCP toolset. The response then recorded each server's fetched tools, and the block to send back is `mcp_tool_listing`.